**What do people mean by a "design system" in Claude? Our marketing lead keeps saying we need one.**

It's your company's design decisions, written down one time in a form that people and software can both reuse. In Claude, its job is to teach Claude your brand. After someone sets it up and it's shared with your organization, the decks, designs and prototypes that your team makes with Claude can begin from your own colors, type and components. Design systems are in beta on the Pro, Max, Ultra, Team and Enterprise plans, and the Free plan doesn't include them. Sharing one with the whole organization takes an owner of that organization.